**Finding permission rules that can't be reached in Claude Code**

A permission rule in Claude Code can end up unreachable, and fixing it means knowing where the rule came from. On January 9, 2026, version 2.1.3 began detecting such rules and warning about them, naming each rule's source and giving fix guidance a user could act on. Those warnings appeared after saving rules and also in `/doctor`.

```
/doctor
```